**Choosing the account and the right skill**

Two choices come up at the start of a Google Merchant Center task in Claude through Markifact: which Merchant Center account to work on, and which specialised skill suits the job, for example the one for disapprovals, the one for products, or the one for promotions and shipping. In the Google Merchant Center by Markifact plugin, both choices are handled by the skill for starting any such task, google-merchant-center.